Over one week, a regional bank's in-house attorney receives three subpoenas. All three cite the same lawsuit, which she has never heard of and in which the bank is not a party.

The portfolio cross-check in the subpoena-triage skill, part of the litigation-legal plugin in Anthropic's claude-for-legal repository, addresses both oddities. Claude compares each subpoena against the company's matter log, `_log.yaml`. For a third-party subpoena with an unrecognized caption, the skill tells Claude to capture the parties and log it as a standalone inbound item.

When several subpoenas come from the same case, the skill tells Claude to flag coordinated issuance, because a single response strategy may apply. The wording is conditional, so the flag gives the attorney a reason to consider one strategy for all three, and she makes the decision.